**Q: My understanding is that in the `code-quality` example plugin, a skill is a whole folder with extra material, not a single file. Have I got that right?**

You have. In `code-quality`, the sample Claude Code plugin from the `plugin-structure` skill of the `plugin-dev` plugin (repository `anthropics/claude-plugins-official`), each skill has its own subdirectory under `skills/`, containing a `SKILL.md` and a supporting folder. The two skills use different supporting folders. `code-standards` has `references/` with `style-guide.md`, while `testing-patterns` has `examples/` with two JavaScript files, `unit-test.js` and `integration-test.js`.

```
skills/
├── code-standards/
│   ├── SKILL.md
│   └── references/
│       └── style-guide.md
└── testing-patterns/
    ├── SKILL.md
    └── examples/
        ├── unit-test.js
        └── integration-test.js
```